Hoping to learn from a real example before writing instructions for his houseplant-care chatbot, a developer spends an evening coaxing Claude Sonnet 5.6 on claude.ai to recite the directions it was given. He pastes fragments into a notes file with no way to tell whether they are accurate or complete.

The coaxing is unnecessary, because the text is published. Those standing directions are called a system prompt, and the one Claude Sonnet 5.6 (`claude-sonnet-5-6`) uses on claude.ai and in the Claude apps appears in the Claude Platform release notes at https://platform.claude.com/docs/en/release-notes/system-prompts/claude-sonnet-5-6. He can read it there in place of his fragments. For advice on getting the best results from this model in his own product, the prompting guide for Claude Sonnet 5.6 is at https://platform.claude.com/docs/en/build-with-claude/prompt-engineering/prompting-claude-sonnet-5-6.